**If bigger tokens are more efficient, why doesn't a model like Claude use whole words for everything?**

Because efficiency is only one side of a trade-off. Tokens are the smallest units a language model processes, and they range from words down to subwords, characters, and even bytes for Unicode. Larger tokens improve data efficiency, both in inference (running the model) and in pretraining (its initial training on a large text corpus), which is why they are used when possible. Smaller tokens do a job the large ones can't: they allow the model to handle words that are uncommon or that it has never seen before, such as a freshly coined slang term or an obscure surname.